A platform engineer at a bank maintains a Claude Code marketplace whose repository includes several git submodules. His formatter plugin lives at `./plugins/formatter` and uses a rules library kept in a submodule. He needs to know whether users will receive that library when Claude Code clones the marketplace.

For a plugin in a subdirectory, Claude Code v2.1.295 or later fetches a submodule in three cases. The first is when the plugin is inside the submodule, meaning the submodule is the plugin's directory or a directory above it. The second is when the submodule is anywhere under the plugin's directory. The third is when a symbolic link committed to the repository has its target in the submodule.

Placing the library under `plugins/formatter`, or committing a link that targets it, meets the rule. A marketplace added with `--sparse` fetches no submodule.